Before recommending anything to a client who runs a pet supply store, a consultant named Adaeze wants a count of what the integration exposes and which parts of the business it touches.

The Shopify plugin for Claude lists 24 tools on its Claude marketplace page. Sorted by name, they cover these areas:

- Products: five tools, such as `create-product`
- Collections: five tools, such as `get-collection`
- GraphQL: four tools, such as `graphql_query`
- Orders: `list-orders` and `get-order`
- Inventory: `get-inventory-levels` and `set-inventory`
- Shop information: `get-shop-info` and `switch-shop`
- Customers: `list-customers`
- Discounts: `create-discount`
- Analytics: `run-analytics-query`
- Images: `upload-image`

Adaeze can hold the client's weekly chores against these ten areas and see which ones have a matching tool name.